Before unlocking an "advanced analysis" tab, the backend of an exploit-research notebook needs a yes-or-no answer: is Anthropic's extra access really in effect for this customer right now?

On Claude Platform the answer sits on the customer's user profile, the record whose ID the product sends on every request made for that end customer. The backend retrieves the user profile and reads its `programs` field, which has one key per Anthropic program, such as `cyber`. Only an object with `status` set to `active` shows the program as applying. An object with `pending` or `rejected` does not, and `null` means Anthropic has no status to report.

Given the retrieved profile parsed into a Python dictionary:

```python
entry = profile["programs"]["cyber"]
applies = entry is not None and entry["status"] == "active"
```